**Do we still have to go through Anthropic to change which IP addresses can reach Claude?**

No. Claude Enterprise admins can set up and manage their IP allowlist on their own, without involving Anthropic. This self-serve option was announced in beta on November 5, 2026. An IP allowlist is the control that restricts access to the IP addresses your organization has approved. Note its scope when you plan around it: Anthropic says it limits access to most Claude products, which is not the same as all of them.